**The 1024-character limit during description optimization**

The 1024-character limit is a hard cap that the Agent Skills specification enforces on the `description` field in `SKILL.md` frontmatter. It matters during description optimization, the loop of testing a description against eval queries and revising it, because descriptions tend to grow as they are optimized. Checking that the text remains under 1024 characters is part of each revision.